A solo attorney advising a bicycle-parts maker has three competitor patents the client sent over, but no patent database hooked up to his tools. He wonders whether a first patent check is possible at all.

It is, with a stated limit. The fto-triage skill in Anthropic's ip-legal plugin (claude-for-legal repository) runs freedom-to-operate triage, a first look at potentially blocking patents. It starts with intake covering five things: the product or process, technical detail, jurisdictions, known patents and timing. It then runs a preliminary patent search if a connector is available, either Solve Intelligence Patents or another patent-research MCP. With no connector, the skill has Claude say so in the output and proceed with the patents the user has supplied. His triage would rest on the client's three patents, and the output would state that no search connector was available.